**FSLogix containers are in place, yet some users still lose Claude Desktop 3P history after sign-out. Why?**

Check where those users' data is stored. For Claude Desktop on third-party (3P), FSLogix profile containers aren't enough when a user's data is in a `Packages` folder. FSLogix keeps `%LOCALAPPDATA%\Claude-3p\`, but it doesn't keep the package's `LocalCache` folder.

On a Windows virtual desktop that resets at sign-out, data that isn't kept is lost, such as chats, tasks, memory, designs, and slide decks. The requirement is to keep each user's whole Windows profile, including `%LOCALAPPDATA%`, from one sign-in to the next, and FSLogix falls short of that for users whose data sits in the `Packages` folder.